The step is the amount by which an organization's per-minute token usage on a Claude model can exceed its recent peak under a ramp limit, the Claude API's cap on usage growth. It varies by model and can change. The ramp limit error message usually states the step, together with the current ramp limit and the rate limit. After a ramp limit 429, hold traffic at a level where requests succeed, then raise it by at most one step per minute.